The Levels connector, which brings a user's Levels data into Claude, includes six tools for glucose and related data. Three carry glucose in their names: `get_glucose_readings`, `get_glucose_spikes` and `get_glucose_summary`. The other three are `get_day_stats`, `get_trends` and `get_zones`. The connector's Claude marketplace listing names daily stats, glucose readings and spikes, Zones and long-range trends among the data a user can see.